**My agent runs for ages. A fast model is cheap but loses the plot, and the smartest model costs too much for every token. Is there some middle ground on the Claude API?**

Look at the advisor tool, which launched in beta on April 9, 2026. It pairs two models. The executor is a faster model that generates most of the tokens. The advisor is a higher-intelligence model that supplies strategic guidance in the middle of generation.

This design suits long-horizon agentic workloads like yours. Quality gets close to what the advisor model would reach working alone, while the bulk of token generation happens at the executor model's rates. To use the beta, include the beta header `advisor-tool-2026-03-01` in your requests.